**Too much thought and too little: the two failure directions on Claude Opus 4.8**

Reasoning depth can miss in either direction. On the Claude API, two controls shape it for Claude Opus 4.8: the effort parameter, which trades intelligence against token spend, and adaptive thinking. Thinking stays off for this model unless the request explicitly includes the setting below, and after that the prompt can influence how often it triggers.

```text
thinking: {type: "adaptive"}
```

*Excess* has two recognizable sources. The first is `max` effort, which raises performance in some use cases but can sometimes overthink, and whose extra tokens might yield diminishing returns. It belongs in a test on intelligence-demanding tasks before it belongs in production. The second is a large or complex system prompt, which can make Claude Opus 4.8 think more often than the developer wants. Guidance in the prompt addresses that case, and its effect on performance should be measured:

```text
Thinking adds latency and should only be used when it will meaningfully improve answer quality — typically for problems that require multistep reasoning. When in doubt, respond directly.
```

*Shortfall* appears at the other end of the scale. The `low` level exists for brief, scoped tasks and for latency-sensitive work that is not intelligence-sensitive; given a moderately complex task, Claude Opus 4.8 at `low` carries some risk of under-thinking. The `medium` level suits cost-sensitive applications that accept less intelligence for fewer tokens. When a hard workload at `medium` shows under-thinking, raising effort comes first, and prompting for deeper thought directly is available when finer control is needed.